The message threads feature is absent from Claude Models on Google Cloud (Google managed). Its absence doesn't depend on Resumable Messages, the beta feature that continues a stopped turn with a resumption token. A request that sends the `resumption-2026-10-08` beta header has no access to threads on this platform, and a request that omits the header has none either. Resumable Messages itself is offered there in beta, so turns can be resumed without threads.